**`/pr-comments [PR]` in Claude Code (removed)**

`/pr-comments` was removed from Claude Code in v2.1.91. The replacement is to ask Claude directly to view the pull request comments. On versions before v2.1.91, the command fetched and displayed the comments from a GitHub pull request. It detected the PR for the current branch automatically, or accepted a PR URL or number as an argument, and it required the `gh` CLI.